The log of a payments startup's prompt-checking service looks incomplete. Engineers' Claude Code sessions appear, each with a verdict, yet the hosted reviews on their GitHub pull requests never show up, and neither do some uploaded files.

This matches the scope of Inference hooks in a Claude Enterprise organization. The organization's AI security server allows or denies each governed request and each covered file in real time. Governed requests are the inference requests behind a user's conversation or session. Anything outside that scope gets no verdict.

Code Review (research preview) makes its own model calls on pull requests, and these aren't sent to the endpoint; a local `/code-review` in Claude Code is governed. The `file` event fires only when **Check files** is on, and only for files that a file check covers. File checks are in beta and cover only some claude.ai uploads.